chiusura-cantiere is a skill in the Plintify plugin for Claude, which deals with Italian construction documentation. It covers the checklist for closing a construction site, kept the way the works director (direttore dei lavori) and the contractor (impresa) keep it. Plintify's marketplace listing describes the checklist as having one row per document. Examples it gives include the agibilità with its attachments and the declarations of conformity for building systems (dichiarazioni di conformità degli impianti).